Timing each of Claude's browser calls, recording its ID, and rewriting the output of one member can all happen in a single Python method. With the beta browser toolset in the Anthropic Python SDK, that method is `execute`, defined in a subclass of your driver. The ID comes from `context.tool_use`, with `"-"` as the fallback; you supply `log` and `redact`.

```python
def execute(self, context, name, input):
    started = time.monotonic()
    result = super().execute(context, name, input)
    elapsed_ms = (time.monotonic() - started) * 1000
    call_id = context.tool_use.id if context.tool_use else "-"
    log.info("%s %s %.0fms", call_id, name, elapsed_ms)
    return redact(result) if name == "get_page_text" else result
```